Priya, a backend developer at a travel startup, likes how Claude handles requests in her company's Slack. Now she wants an agent for her own application, and she would rather not write the harness around the model or run the infrastructure herself. She starts by browsing Claude Tag's admin settings.

Claude Tag is the wrong place for this job. The product that fits is Claude Managed Agents, a separate offering aimed at developers: a pre-built agent harness running in managed infrastructure.

Priya configures it on the Claude Platform through the Managed Agents API, not on the claude.ai settings pages for Claude Tag. She needs a Claude API key, because access to Managed Agents requires one. Nothing she changes in Claude Tag admin settings configures a Managed Agent.